**How to build and configure the claude-cookbooks research-agent image**

These steps produce the container image used by the hosting example in `claude_agent_sdk/hosting/` of Anthropic's claude-cookbooks repository.

**1. Start from the parent directory.** The build context, which is the directory whose files Docker can use during the build, is `claude_agent_sdk/` and not `hosting/`. The image needs `research_agent/` and `utils/` alongside `hosting/`.

```bash
cd claude_agent_sdk/
docker build -f hosting/Dockerfile -t research-agent .
```

**2. Check which builder you have.** The build relies on a sibling ignore file with a prefixed name, `Dockerfile.dockerignore`, and that file requires BuildKit. Docker 23.0+ and Docker Desktop use BuildKit as their default builder. With an older engine, run the build with `DOCKER_BUILDKIT=1`.

**3. Supply the environment.** One variable is required, `ANTHROPIC_API_KEY`. Among the optional ones, `MODEL` defaults to `claude-sonnet-5-5`, and `CLAUDE_CONFIG_DIR` defaults to `/data`. Mount that directory if you want persistence. The `.env.example` file in `hosting/` covers `ANTHROPIC_API_KEY` and `MODEL`.

**4. Confirm that the server is alive.** The image listens on port 8000 and offers a liveness check intended for orchestration:

```
GET  /health
     → 200 {"status": "ok"}
```

**5. Keep the port private.** By default the server performs no authentication, so port 8000 should not be exposed directly to the internet. The README requires a gateway or proxy in front of it that authenticates callers and forwards only the session_ids that belong to them.